**Q: How does Claude for Government pick a seat tier for a new member, and what if that tier is full?**

Claude for Government release 2026.11.05.1 changed two things. Group mappings began to apply at first sign-in for members whom your directory has already synced with that email. The release also added **New members start here** to Anthropic-managed seat tiers: while it is on, new members in no mapped group start on that tier or get no seat.

If the mapped tier or the **New members start here** tier is full, a member who signs in gets no seat, and directory sync (SCIM) doesn't add or re-enable the member.